To become a Common Room record, a row from a seller's pasted list must first be approved. An approved row is then created from the identifier it carries, whether an email, a LinkedIn URL or a domain, or from a Prospector ID if the lookup in Common Room's Prospector turned one up. Claude does this by applying Step 5, the save procedure of the Common Room plugin's prospect skill, at the end of that skill's List Mode.